Having moved its subtitle-review agent to a new setup, a video localization studio wants to shut down the old path into its private glossary server. The admin has found the right list in the Claude Console but sees no obvious shutdown button.

The path is an MCP tunnel, a research preview feature of Claude Platform that carries traffic to MCP servers inside a private network. The control is called **Archive**, and it sits in the row menu of each tunnel in the list on the MCP tunnels page. Confirm that the sidebar's workspace picker shows the workspace holding the tunnel, open the row menu for that tunnel, and select **Archive**. The admin role in the organization is required.

Check the tunnel's name before selecting the action. It cannot be reversed, and the tunnel refuses connections immediately afterward.